**Compose restore: must I substitute my database name in the rename?**

*I've loaded a backup of self-hosted Claude Managed Agents on Docker Compose and want to make the restored copy the live one. I don't remember what the database is called.*

You don't need to. The `postgres` container sets `$POSTGRES_USER` and `$POSTGRES_DB`, so leave those variables as written. From the old Compose directory, run one command that performs both renames:

```bash
docker compose exec -T postgres sh -c 'psql -U "$POSTGRES_USER" -d postgres \
    -c "ALTER DATABASE $POSTGRES_DB RENAME TO ${POSTGRES_DB}_upgraded" \
    -c "ALTER DATABASE ${POSTGRES_DB}_restored RENAME TO $POSTGRES_DB"'
```

The first statement keeps your current database on disk under a name ending in `_upgraded`. The second gives the `_restored` database the original name, so connection settings keep working. Run `ANALYZE` on it next.